# A TypeScript function that explains an empty attestation comment

A control in a Compliance API Security posture response (`GET /v1/compliance/organizations/{organization_id}/security_posture`) can carry an `attestation` with a `comment` field. The top-level `comments_status` field says what a `null` there means. This plain TypeScript function turns it into display text.

```typescript
function explainNullComment(commentsStatus: string): string {
  switch (commentsStatus) {
    case "not_permitted":
      return "Hidden: the key lacks the needed scope";
    case "not_enabled":
      return "Not returned for this organization";
    case "requires_organization_key":
      return "Hidden: the key was not created in this organization";
    case "available":
      return "None, or saved moments ago";
    case "unavailable":
    default:
      return "Could not be read for this response";
  }
}
```

The parameter is a `string`, not a union of five literals, because further values can be added. The `default` branch handles any unfamiliar value as `unavailable`.

Only the first two branches match what the endpoint sends. It returns no comments at all: each `comment` is `null`, and the status is either `not_permitted` or `not_enabled`. Neither message says "no comment exists", since the Security posture page may display one for the same attestation.

`not_permitted` describes a key that holds neither `read:compliance_user_data` nor `read:org_audit`, and such a key also gets `null` in every `attested_by`, the object that identifies who attested. That object is filled only with `read:org_audit`, or with `read:compliance_org_data` and `read:compliance_user_data` together. A key whose only scope is `read:compliance_user_data` never reaches this function, because its request is refused with a 403.

The remaining branches cover values that the schema defines. `requires_organization_key` applies to a key created outside the organization, such as one for the parent organization, and a retry changes nothing. With `unavailable`, a later request might work, although some causes persist until the customer acts. `available` means that comments were read.